**What's the full sequence for a scope added after go-live, test included?**

*I did the original Keycloak setup for self-hosted Claude Managed Agents last quarter and have forgotten the details.*

1. Create the scope's realm role.
2. Create the client scope with the scope's name, its **Audience** mappers, and the role.
3. Attach it to the deployment's client as optional.
4. Assign the role to any users that the scope's agents already have.
5. Run the role removal test.

For that test, use a test agent whose user has every scope's role. Remove one role at a time and call a tool that needs it, with a new session and a vault credential with every scope. The deployment log must have `did not accept`, and the call must work after you restore the role. Delete the test user afterward.